**Q: How can I tell whether BM25 is contributing anything to my hybrid results, and why do the counts I get back contain halves?**

Look at all three return values. The Python function `retrieve_advanced` in the Claude Cookbook guide "Enhancing RAG with contextual retrieval" (September 13, 2024) returns `final_results, semantic_count, bm25_count`. Every item in `final_results` has `chunk`, `score`, `from_semantic` and `from_bm25`, so you can see which retriever found it. The two counts tally credit across the returned results:

```python
if is_from_semantic and not is_from_bm25:
    semantic_count += 1
elif is_from_bm25 and not is_from_semantic:
    bm25_count += 1
else:  # it's in both
    semantic_count += 0.5
    bm25_count += 0.5
```

Halves come from chunks that both semantic search and BM25 keyword search found, where the credit is split evenly. Comparing the two counts shows how much each retriever contributes.